Six method and path pairs on `api.anthropic.com:443` are all that the Claude Managed Agents worker, `ant beta:worker run`, calls when the agent has no skills and no memory store. The OpenShell demo in anthropics/claude-quickstarts permits exactly those, for `/usr/local/bin/ant` and whatever processes it starts. Any other request to the host is blocked only because of `enforcement: enforce`: under `audit`, the default in NVIDIA OpenShell, a violation is logged and still passes. This one rule is the whole `network_policies` part of the demo's `policy.yaml`.